**`/eval-builder` test set size**

`/eval-builder`, a Claude Code command in public beta for Claude subscriptions, runs `/code-review` against a test set of past pull requests from your Git history. The first set it builds holds up to three pull requests that introduced a bug, plus similar healthy ones with no known bug. Before trying out a `REVIEW.md` rule, ask Claude to add more. The target is at least 20 bug-introducing pull requests and an equal number of healthy ones, because at that size the eval's scores hold steady enough to compare between runs.